**Comparison: how eight states divide their Medicaid manuals**

States split Medicaid policy into files in very different ways. The descriptions here come from `state-policy/STATES.md`, the state policy checklist of the fraud-detection skill in the healthcare plugin of Anthropic's anthropics/healthcare repository.

| State | Collection | How it is divided |
|---|---|---|
| MI | MDHHS Medicaid Provider Manual | one quarterly PDF of about 23 MB |
| AZ | AHCCCS FFS Provider Billing Manual | 29 per-chapter PDFs |
| VA | DMAS MES library | 22 per-service manuals, each with Chapter I–VI PDFs |
| MO | MO HealthNet | about 40 program manuals |
| MA | MassHealth Provider Manual Series | about 50 type-specific manuals |
| IN | IHCP Provider Reference Modules | about 60 per-topic PDFs |
| NC | Clinical Coverage Policies | about 150 numbered, direct-download PDFs |
| WA | HCA Apple Health billing guides | 176 dated PDFs on a single accordion index |

Michigan's chapters are internal bookmarks without URLs of their own, and curl fetches the whole file. Virginia shares Chapters I and III across its manuals and embeds revision dates in PDF URLs. Each Massachusetts manual has a Subchapter 4 (130 CMR regulations) and a Subchapter 6 (codes), and every document comes as a PDF and DOCX pair.

Indiana's files are at `/files/modules/<slug>.pdf`, while Missouri's `/media/pdf/<slug>` wrappers lead to dated DOCX files in most cases and PDFs otherwise. The command-line tool curl reaches the North Carolina, Indiana and Missouri files without a login.

Arizona's fee-for-service (FFS) manual lacks a standalone lab chapter and has the AMPM as its coverage-policy companion. In Washington, NEMT (non-emergency medical transportation) is brokered, and HCBS (home and community-based services) and personal care fall under DSHS, not HCA.